Less than $0.01 per session save, that is, under one cent, is the typical cost given for one Claude Code memory plugin. The number is the claim of the plugin's own listing on the Claude marketplace and is presented there as a typical amount. It refers to Remember, which captures sessions automatically and has Claude Haiku summarize them into daily logs.